A librarian who runs evening classes for adults wants an example of software that encourages careful reading of AI answers without preaching. The discernment-nudge skill in Anthropic's anthropics/skills repository fits. It is a file of instructions telling Claude to add short follow-up questions after certain answers, and its stated goal is to model three discernment habits from the AI Fluency framework, "not to lecture about them." The first habit is checking facts: which specific claims are worth verifying, and against what. The second is questioning reasoning: where the logic took a step the user might want to see justified. The third is noticing missing context: what the answer had to assume because the user didn't say. The modeling happens in the questions themselves, each tied to something specific in the answer.